**Nobody has touched our Compliance Access Key in ages. Has it timed out by now, or must I kill it by hand?**

It hasn't timed out. Compliance Access Keys for Claude's Compliance API do not expire on their own, so an unused key stays valid until someone deletes it. Before you delete it, make sure nothing still depends on it. Deletion applies from the very next request, with no grace period, and the same is true when you delete a Console Admin API key. If a job might still be using the key, move that job to a replacement key and confirm it works first.